**Q: Who is John Kennedy in the Panorama story, and what problem does he say school districts have?**

John Kennedy was formerly founder and CEO of Mesa, which the K-12 education company Panorama acquired in 2023. He is quoted throughout Anthropic's case study on Panorama's use of Claude. The problem that he names is fragmented data: “One of the biggest challenges for school districts is that their data is fragmented across different systems. Student grades, assessment results, and screening data all exist in separate places, making it nearly impossible to get a complete view of how students are performing.”